The Go SDK tool runner (beta) for the Claude API provides no hook for modifying the outer `tool_result` block that wraps a tool's output. The inner content blocks are different, because the tool's handler function builds and returns them. A handler can set `cache_control`, the metadata used for prompt caching, on those inner blocks through the `CacheControl` field. Below, `input.Query` comes from the handler's input struct.

```go
return anthropic.BetaToolResultBlockParamContentUnion{
	OfText: &anthropic.BetaTextBlockParam{
		Text:         fmt.Sprintf("Found 3 documents matching: %s", input.Query),
		CacheControl: anthropic.NewBetaCacheControlEphemeralParam(),
	},
}, nil
```